**`present_occupancy_calendar`, `present_plan_mix` and `present_event_pacing`**

`present_occupancy_calendar`, `present_plan_mix` and `present_event_pacing` are components found in the examples of Anthropic's anthropics/commerce-agents repository. They are not among the reference merchant agent's built-in components. Each is added as an extension, which is how a vertical, a deployment for a particular line of business, brings its own components to the merchant agent. The commerce-ui-tools skill covers the topic.

```
present_occupancy_calendar
present_plan_mix
present_event_pacing
```